# How to prepare a Kubernetes upgrade of self-hosted Claude Managed Agents to 0.20.0

Do this preparation ahead of the maintenance window, the period when the server is unavailable while releases are switched. The goal is an extracted copy of the new release that holds a copy of your settings. Hold on to the old archive, the old images, and the old settings, because a rollback needs them.

**1. Check `pg_dump`.** The machine that runs the upgrade needs a `pg_dump` whose major version equals that of your database server (16 or later). With a mismatched version, a restore can fail. Confirm that it can connect to the database. In a default install, the password is in the `cma-server-db` Secret.

**2. Extract the new archive, then build and push its images.** Tag the images with the new release number. Don't delete the old sandbox image from your registry, since some existing sessions continue to use it.

**3. Copy your Helm values files.** Put the server values file, `cma-server-values.yaml`, and every sandbox values file, such as `cma-values.yaml`, in the top directory of the new archive.

**4. Declare the release.** Add this line at the top level of each copied file:

```yaml
release: 0.20.0
```

`helm upgrade` fails without this setting, so check the sandbox files as well as the server file.

**5. Update any image settings.** Search the copies for `image.tag`, `image.reference`, and `image.references`. Wherever one is set, change it to name the images from step 2. A stale value here is easy to miss, because Helm can report success while the old images keep running.